**Which Anthropic Go SDK version added claude-haiku-5-5, claude-fable-5-2 and claude-mythos-5-2?**

*Need the minimum anthropic-sdk-go versions for these three models.*

They came in two separate releases of the Anthropic Go SDK. `claude-haiku-5-5` was added in 1.79.0 on 2026-10-07, a release that also introduced typed tool calls for the computer and browser toolsets. `claude-fable-5-2` and `claude-mythos-5-2` arrived together later, in 2.8.0 on 2026-11-09.

If you're moving from a 1.x release to reach 2.8.0, note that you cross 2.0.0 (2026-10-21), whose support for API version 2026-10-21 was flagged as a breaking change.